Publishing day at a small podcast network means sending episode files to a hosting dashboard. The agent fills in titles and show notes correctly, but it can't attach the audio.

In the browser toolset (beta, Python and TypeScript SDKs), the `file_upload` member, the action that attaches files to a page, is off by default. There is a second barrier: with no `file_policy` (TypeScript: `filePolicy`), the SDK refuses every upload that gives a path or a document ID.

To enable uploads, use a driver that implements `file_upload` and turn the member on in `configs`. Pass a `confirm` callable, the approval function that `file_upload` requires. Then pass a `BetaLocalFilePolicy` in Python or a `BetaNodeFilePolicy` in TypeScript with one upload directory that holds only the task's files, such as `/task/uploads` containing this week's episodes. That policy protects only a browser sharing the filesystem of the process that runs the SDK.